Whether past reasoning costs input tokens on the next Claude API turn comes down to one question: did it remain in the context? Blocks that remain are charged as input, and blocks that the API removes are free of charge. The answer varies by model, so a developer comparing the cost of multi-turn conversations across Claude models should check which earlier thinking blocks each one keeps and which ones get stripped or dropped.